**`agent_toolset_20260401` in a Get Agent response**

`agent_toolset_20260401` is the `type` of the toolset found in the `tools` array of the example response from Get Agent, the Claude API's beta Managed Agents endpoint `GET /v1/agents/{agent_id}`. The toolset has a `configs` array, which is empty in the example, and a `default_config` object holding `enabled` and `permission_policy`.

```json
"tools": [
  {
    "configs": [],
    "default_config": {
      "enabled": true,
      "permission_policy": {
        "type": "always_ask"
      }
    },
    "type": "agent_toolset_20260401"
  }
]
```